`web_search_20260318` and `web_fetch_20260318` are the versions of the Claude API's web search tool and web fetch tool that became supported on June 11, 2026. Both introduced one new parameter, `response_inclusion`, which drops result blocks from the API response once they have been consumed. The option was aimed at agentic workflows. Neither version calls for a beta header.

```
"type": "web_search_20260318"
"type": "web_fetch_20260318"
```